**My agent announced that it "probably can't reach the internet" and never checked Claude's pricing docs. What should it have done?**

It should have tried the fetch instead of assuming that access was blocked. The recommended route to current platform.claude.com docs is the Claude Platform docs MCP server, through its `search_docs` and `get_doc` tools. Two situations call for the fallback: those tools aren't available in the session, or a call to one of them fails. In either case a web fetch tool or `curl` does the job:

```bash
curl https://platform.claude.com/docs/en/about-claude/pricing.md
```

Docs URLs that end in `.md` return Markdown, so this command gives the agent the Pricing page in that format, with current rates per million input and output tokens.